Amara has just transferred onto a database team and joined its incident channel. Automated posts keep appearing, and she wants one place showing what is scheduled and what is still on trial.

Teams set up with the `oncall-setup` skill from Anthropic's oncall-kit get a routine registry for this purpose. In Phase 4 (Install), after humans paste the routines, Claude creates or updates a channel canvas, or a pinned message where canvases aren't available, titled "Standing work in this channel". It lists every routine's name, schedule, one-line purpose, live-or-shadow status and last-changed date. A closing line reads "to change when/where, edit the routine here; to change how/policy, PR {{repo}}". The skill tells Claude to keep the registry current whenever standing work changes, so what's running is legible at a glance to anyone who joins.